**Q: What does the WisdomAI harness do when someone asks a question in Claude?**

According to its Claude marketplace listing, the WisdomAI harness does five things at runtime while applying data access and business definitions to a question:

1. It selects the right context for each question.
2. It enforces row- and column-level security for the person asking, meaning limits on which rows and columns that person can see.
3. It optimizes execution for the underlying platform.
4. It verifies results.
5. It repairs failed queries.

"Harness" is the listing's term for WisdomAI's role inside Claude, as distinct from connectors, which provide access, and from catalogs and semantic layers, which provide definitions.